While reading through the Claude for Manufacturing plugin, a developer asks why a whole shared file is spent on where rates are kept, when several skills already said to keep them secret.

The file, `shared/secret-config.md`, explains its own origin. Before it existed, the rule about keeping sensitive values on the encrypted/secret side of config appeared across three skills, `onboarding`, `quote-build` and `daily-production-report`, with no mechanism behind it. That meant a rate could never actually be stored.

The gap mattered because `quote-build` blocks the line that a missing rate feeds. With no way to store a rate, every quote would have blocked on labor and burden. The file was written to define what the storage rule means in a running plugin, so that no skill has to invent it.